**I figured Claude Code would prompt me to approve tools during `claude plugin eval`, like in a normal session. It never asked, and my case couldn't write anything. What happened?**

Eval runs never pause for permission. If a built-in tool needs a grant and you didn't supply one, Claude Code takes that tool out of the session, so Claude has no way to call it. Look at the progress output: a tool that the case asked for but you didn't grant is listed there as `not granted`.

Grant it up front with `--allow-tools`, which applies to all cases in the run:

```bash
claude plugin eval . --allow-tools Write
```